Over a semester, a plan serves a student better than drilling cold: that is the reasoning Anthropic's law-student plugin gives for suggesting a schedule first to students who aren't preparing for a bar exam. The schedule draws on classes, exam dates and weak areas, and it proposes times for drilling, outlining and practice exams. At the close of the `cold-start-interview` skill in the claude-for-legal repository, Claude is told to point such students to `/law-student:study-plan`.